**The "Requests" tab for skill and plugin reviews**

The "Requests" tab sits in Organization settings > Plugins & skills for Claude organizations on Team and Enterprise plans. It is where skills and plugins that users submit to the organization library wait to be reviewed. Two kinds of people can act on these requests: Owners, and anyone whose role has Libraries set to "Can manage." A reviewer does not need to be an Owner, provided their role carries that Libraries setting.